Before an analysis is shared, it can be put through QA for methodology, accuracy and bias by typing `/validate`. For presenting results there are two other commands: publication-quality visualizations made with Python come from `/create-viz`, while interactive HTML dashboards with filters and charts come from `/build-dashboard`. Anthropic's Data Analyst plugin, found in the anthropics/knowledge-work-plugins repository, supplies all three slash commands.